**Our team has chores everybody repeats daily. Is that the sort of thing Boris Cherny hands to loops and routines?**

Yes. In the Ramp episode of Office Hours, Boris Cherny, creator of Claude Code at Anthropic, described loops as slicing a horizontal off the work of a group of engineers. If there is one task that every engineer does every day, he said, you can maybe put it in a loop or a routine. His examples were code review, babysitting a PR and addressing feedback, and he said his team has dozens of these. One of his own is a routine that runs every day to delete dead code.